Priya maintains an MCP server that exposes a warehouse stock sheet as a resource. She has been re-reading the sheet by hand after every edit to see whether clients would hear about changes. The MCP Inspector can check this directly with a resource subscription.

Her server speaks the protocol as it was before the 2026-07-28 revision, which the Inspector calls the legacy era and uses by default. On that connection, clicking **Subscribe** on the resource sends `resources/subscribe`. The Subscriptions section then lists the resource's URI, with no stream-status indicator beside it. When the stock sheet changes, the server emits `notifications/resources/updated`, and the Inspector stamps the last-updated time on the subscribed tile. Priya edits the sheet and watches for that timestamp. Modern-era connections send a different request and do show a status badge.